**`ZOOM_VIDEO_SDK_SECRET`**

`ZOOM_VIDEO_SDK_SECRET` holds the token signing secret for the Zoom Video SDK, according to the Unity environment variable reference in the Zoom Plugin, a partner-built Claude plugin in anthropics/knowledge-work-plugins. Its entry in the Required column reads "Yes (server only)", so the variable is needed but belongs on the server alone. A developer gets the value from Zoom Marketplace -> Video SDK app -> App Credentials.